**Diagnosing initialization trouble on iOS**

When a React Native app has iOS-specific problems initializing the Zoom Meeting SDK, the place to look is three optional fields. The developer confirms that each one is set only if the app needs it and that its configuration is correct. The troubleshooting guide bundled with the Zoom plugin in the anthropics/knowledge-work-plugins repository identifies these fields as `bundleResPath`, `appGroupId` and `replaykitBundleIdentifier`.